**Q: We run Claude Code cloud sessions in our own self-hosted environment. Would clicking "Sign out everywhere" halt them where the API call didn't?**

No. For a Claude Enterprise member, neither the **Sign out everywhere** action on the Members page nor the beta Admin API request `POST /v1/organizations/users/{user_id}/sign_out` stops them. Cloud sessions carry on, in a self-hosted environment and on Anthropic's infrastructure alike. You may notice some disruption: work under way at the moment of sign-out, or starting shortly afterward, can fail while the session itself continues. The person's routines are also unaffected. Those triggered by a schedule or by GitHub events go on launching new sessions.